**I've got a report from last quarter that's exactly what I want, but I've never written a grading rubric in my life. How do I get one for a Managed Agents outcome?**

Your good report is the starting material. When you have no rubric for an outcome in Claude Managed Agents (beta), have Claude analyze a known-good artifact, then turn that analysis into the rubric.

An outcome is a task you define with a `user.define_outcome` event, and its `rubric` field is required: Markdown with explicit criteria that a separate grader can score independently. As you convert the analysis, keep each criterion concrete enough to check alone. Pass the result inline as `{"type": "text", "content": ...}`, or upload it and reference it as `{"type": "file", "file_id": ...}`.